## Operations runbook: starting and stopping per-session memory workers

Scope: a self-hosted Claude Managed Agents environment in which `ant beta:worker poll --on-work` launches one container per session, and each container runs `EnvironmentWorker` to download and sync memory stores.

**Starting a container.** The poller runs your spawn script for each claimed work item and writes the item to the script's stdin as JSON. It does not populate `ANTHROPIC_WORK_SECRET`, the per-session credential, so the script reads, exports and forwards it:

```bash
ANTHROPIC_WORK_SECRET="$(jq -r '.secret // empty')"
export ANTHROPIC_WORK_SECRET
exec docker run --rm \
  -e ANTHROPIC_SESSION_ID -e ANTHROPIC_WORK_ID -e ANTHROPIC_ENVIRONMENT_ID \
  -e ANTHROPIC_BASE_URL -e ANTHROPIC_WORK_SECRET \
  my-sdk-worker-image
```

**Checking the entrypoint.** SIGTERM and SIGINT must be mapped to cancellation by your code, as the worker registers no handlers.

- TypeScript: pass `signal: controller.signal` to `EnvironmentWorker` and call `controller.abort()` when the signal arrives.
- Go: derive the context with `signal.NotifyContext(ctx, os.Interrupt, syscall.SIGTERM)` so it is cancelled.
- Python: cancel the task running `run()` or `handle_item()`.

**Stopping a container early.** Send SIGTERM, then wait 30 seconds or more before any hard kill.

**What each ending does to memory.** A session that finishes normally gets a final sync, up to 30 seconds of upload flushing, and removal of its store directories. Mid-session cancellation drops only the final sync: changed files are uploaded and directories removed. After a kill, none of these steps run.